Anthropic's tax and treasury team uses Claude Cowork in two ways described in Alice Fong's May 2026 article on the company's finance organization. It gets transfer pricing, R&D credit and nexus questions answered with primary-source citations. It also runs indirect-tax and cash reconciliations, which follow the same skill pattern that Anthropic's accounting team uses.